**First time using prompt caching with Claude API tools. If I mark only `get_time` below, is `get_weather` left out of the cache?**

```json
{
  "tools": [
    {
      "name": "get_weather",
      "description": "Get the current weather in a given location",
      "input_schema": {
        "type": "object",
        "properties": { "location": { "type": "string" } },
        "required": ["location"]
      }
    },
    {
      "name": "get_time",
      "description": "Get the current time in a given time zone",
      "input_schema": {
        "type": "object",
        "properties": { "timezone": { "type": "string" } },
        "required": ["timezone"]
      },
      "cache_control": { "type": "ephemeral" }
    }
  ]
}
```

Both tools get cached. The `cache_control` marker is a breakpoint: it sets where the cached prefix ends, and the prefix starts at the first tool in the array. Because `get_time` is the final entry, everything ahead of it, including `get_weather`, falls inside the cached range. One marker on the last entry of `tools` is enough for the whole set of definitions.